An events company has been running webinars through a full-page Zoom interface on its site and now wants the meeting to sit inside its own layout. Kofi, the technical lead, wonders whether everything his hosts use today will carry over, and whom to ask if something is missing.

The Zoom Meeting SDK for Web offers both styles. Client View is the full-page UI, and Component View is the UI that embeds in a custom element. The Component View skill in the partner-built Zoom plugin for Claude (anthropics/knowledge-work-plugins) states: "Component View supports core meeting functionality. Some features from Client View may not be available."

Kofi can compare his hosts' needs with the features that the skill lists as supported, which include Screen Share, Chat, Breakout Rooms, Waiting Room and Live Transcription. For anything more, the skill says to contact Zoom Developer Support to request additional features.